Pinning `uses:` to a commit SHA is mandatory for consumers of the three plugin marketplace CI actions in anthropics/claude-plugins-community: `validate-plugins`, `bump-plugin-shas` and `scan-plugins`. A consumer who wants to know an action's inputs and outputs finds them in that action's own README, while the guidance on SHA pinning is in `validate-plugins/RELEASING.md`. The GitHub repository is deprecated, and its README says it will be archived and then deleted.